**Q: Lint hook is blocking my push to claude-agent-sdk-python. Can I get around it just this once?**

You can. Add `--no-verify` to the push:

```bash
git push --no-verify
```

The hook in question is the pre-push hook that `./scripts/initial-setup.sh` installs for contributors to the Claude Agent SDK for Python repository. It runs lint checks before every push. The `--no-verify` flag is the way to skip it temporarily, with no need to uninstall anything. Keep in mind that the hook's checks match the project's CI workflow, so the lint problem that stopped your push is one that CI also checks for.